`--base-dir <path>` (variable `SELF_HOSTED_RUNNER_BASE_DIR`, default `/workspace`) tells the Claude Code self-hosted runner where to put repository checkouts and per-session working directories. Give every runner in an environment the same value. The runner needs write access to the path or its parent, creates the directory at startup, and otherwise exits with `cannot create or write to base directory`. Before v2.1.225 it created the directory when the first session started, so a bad path failed sessions, not startup. Windows, an unsupported runner host, has no default: the runner exits at startup unless you set the flag or variable. Self-hosted environments are in public beta (Team, Enterprise).